**Compiler and package settings in the Zoom Meeting SDK CMakeLists.txt template**

The CMakeLists.txt template in the partner-built Zoom plugin's Meeting SDK Linux reference (anthropics/knowledge-work-plugins) demands CMake 3.16, sets a Debug build, and compiles with `-std=c++11 -g -O0`. PkgConfig and ZLIB are both required packages. GLib, which the template says is required for the main loop, is located along with GIO through `pkg_check_modules`.

```cmake
cmake_minimum_required(VERSION 3.16)

set(CMAKE_CXX_FLAGS "${CMAKE_CXX_FLAGS} -std=c++11 -g -O0")
set(CMAKE_BUILD_TYPE Debug)

find_package(PkgConfig REQUIRED)
find_package(ZLIB REQUIRED)

pkg_check_modules(GLIB REQUIRED glib-2.0)
pkg_check_modules(GIO REQUIRED gio-2.0)
```